What should a reviewer inspect by eye on an Amazon S3 bucket built with a team's own tooling for Enterprise Frontier Safeguards (beta) customer-owned storage? Put the CloudFormation template beside the build and compare the S3 Inventory configurations, the KMS key's policy and settings (rotation is one), and all bucket policy statements other than the two that refuse other setups' roles. Those items fall outside **Test setup** in the Claude Console. It does check those two statements, and about the key it confirms nothing beyond Anthropic's ability to use it through Amazon S3.